Four share statuses each get their own handler in the Zoom plugin's `ScreenShareManager` example for the Zoom Video SDK on Windows. Before dispatching, the code bails out if the share action or user pointer is null, then takes the status from `getShareStatus()` and the type from `getShareType()` on the share action. All of this happens inside `onUserShareStatusChanged(IZoomVideoSDKShareHelper*, IZoomVideoSDKUser*, IZoomVideoSDKShareAction*)`.

```cpp
switch (status) {
    case ZoomVideoSDKShareStatus_Start:
        HandleShareStart(pShareAction, pUser, type, isMyShare);
        break;
    case ZoomVideoSDKShareStatus_Resume:
        HandleShareResume(pShareAction, pUser);
        break;
    case ZoomVideoSDKShareStatus_Pause:
        HandleSharePause(pShareAction, pUser);
        break;
    case ZoomVideoSDKShareStatus_Stop:
        HandleShareStop(pShareAction, pUser);
        break;
}
```